Recipe selection in the `smb-onboard` checklist of Anthropic's Small Business plugin is keyed by connector category. (1) Any accounting ledger or payments/point-of-sale connector runs `cash-flow-snapshot`. (2) Any CRM runs `lead-triage`, which ranks open leads and recommends today's callbacks, writing nothing back. (3) A storefront or point-of-sale connector holding orders and stock runs `inventory-planner`; a payments-only connector with no stock data belongs under rung 1. (4) Any mail connector searches unread invoice-related emails and surfaces the top 3. (5) Calendar runs `business-pulse`. (6) Desktop only walks through Desktop folder setup and creates the recommended structure.